An `invalid_request_error` rejects a Messages API request in which some `tool_use` block of a computer use batch has no answer. A batch is several actions from `computer_toolset_20260801` returned in one response, and each needs its own `tool_result`, including actions skipped after a failure. An agent loop (the code that runs Claude's calls and returns results) that reads only the first block leaves the others unanswered, so its next API call fails.